Before a skill's description is optimized, the user reviews the queries that will test its triggering. Claude builds a page for this from three inputs: the skill's name goes into `__SKILL_NAME_PLACEHOLDER__`, its current description into `__SKILL_DESCRIPTION_PLACEHOLDER__`, and the JSON array of eval items into `__EVAL_DATA_PLACEHOLDER__`. That array must be left unquoted, since it is being assigned to a JavaScript variable. Claude saves the filled page to a temporary path such as `/tmp/eval_review_<skill-name>.html` and opens it. The template holding these placeholders is `assets/eval_review.html`, used by the skill-creator skill in Anthropic's claude-plugins-official repository on GitHub.